The head of a teaching and learning center has been asked how a university can help professors redesign exams and assignments now that students have AI tools. She wants an example from an institution that has tried. At Syracuse University, which gave Claude to every student, faculty member and staff member, the vehicle is an educational series. Jeff Rubin, Syracuse's Chief Digital Officer, said the series is how the university shows faculty to change assessment in the age of AI. He also spoke from his own teaching: he had changed assessment in his classes and said "it works." In one class he replaced a multiple-choice practice exam with one where students type a definition and Claude grades it, and he reported exam scores 12 points higher than they had ever been.